**HTTP 529 and its streaming counterpart**

High usage on the Claude API shows up differently depending on how a request is made. Without streaming, the condition corresponds to HTTP status code 529. With streaming, the error may instead arrive as an event within the streamed response. Anthropic's Claude Cookbook guide on retrieval augmented generation (July 2, 2024), in evaluation questions written for Claude 3-era models, identifies that event as `overloaded_error`.